**Why a background subagent shows no usage in a Claude Code hook**

A PostToolUse hook on the `Agent` tool finds no usage fields when the subagent runs in the background. The reason is that the call returns as soon as the task is backgrounded. For a subagent launched in the background that is right away, and for a foreground task that Claude Code moves mid-run it is the point of the switch. What the hook does get in `tool_response` is `agentId`, `description`, `prompt`, `outputFile`, and `resolvedModel`. To recognize the case, check `status`: foreground runs give `"completed"`, and background ones give `"async_launched"`.